Chunking alone doesn't break an S3 upload through a Claude Tag federated AWS connection. Default uploads from the AWS CLI and SDKs, even those split into chunks with a checksum trailer, are signed by Agent Proxy. The unsupported form is one where the client puts a signature on each chunk individually, which the CLI and SDKs produce only for a profile with payload signing enabled. Such an upload fails with this reason:

```
chunked signing (<mode>) is not supported through the proxy
```